The `/validate-data` skill in Anthropic's Data Analyst plugin shows a sample docstring header for any SQL or Python code that may be reused. The sample describes a monthly cohort retention analysis and records the analysis name, author, date, data source, last-validated date and result, purpose, assumptions and output.

```python
"""
Analysis: Monthly Cohort Retention
Author: [Name]
Date: [Date]
Data Source: events table, users table
Last Validated: [Date] -- results matched dashboard within 2%

Purpose:
    Calculate monthly user retention cohorts based on first activity date.

Assumptions:
    - "Active" means at least one event in the month
    - Excludes test/internal accounts (user_type != 'internal')
    - Uses UTC dates throughout

Output:
    Cohort retention matrix with cohort_month rows and months_since_signup columns.
    Values are retention rates (0-100%).
"""
```